**Q: We're moving from cloud to a self-hosted environment in Managed Agents. Does attaching memory stores to a session change, and how many can we attach?**

The attach step is identical. In Claude Managed Agents, both environment types take memory stores through `resources` when the session is created. Each entry names the type, the store's ID and an access level. Here is the argument in Python, with `store_id` holding your store's ID:

```python
resources=[
    {"type": "memory_store", "memory_store_id": store_id, "access": "read_only"}
]
```

One session accepts up to 8 memory stores. Self-hosted use needs a Python, TypeScript or Go SDK worker to mount them, and it isn't offered on Claude Platform on AWS or Claude Models on Google Cloud (Anthropic managed).